Safety classifiers were part of Claude Fable 5 from its launch on June 9, 2026. They ran at two points: on the incoming request, and while the response was being generated. A decline by a classifier showed up in the Messages API response as a stop reason:

```
stop_reason: "refusal"
```

Billing depended on timing. When the refusal came before any output had been generated, the request was not billed.